`limited` networking in Claude Managed Agents (beta) works for web jobs only when the sites can be written into `allowed_hosts` beforehand, because `web_search` and `web_fetch` reach no other hosts. If that list cannot be drawn up, the remaining choice opens outbound access for the entire sandbox along with the web tools, so no secret or sensitive file should be placed in it. That mode is `unrestricted`. It should be offered to the user together with this warning, and not chosen on the user's behalf.